**Claude Desktop on 3P and the LLM gateway**

Claude Desktop on 3P, the third-party deployment of Claude Desktop, runs the sessions in its Claude tab and its Code tab on Claude Code. Claude Code sends those sessions' requests to the organization's LLM gateway, which passes them on to the model provider. Because both tabs depend on that path, an administrator should check the gateway against each gateway requirement before rolling Claude Desktop out. The requirements cover areas such as caching, streaming, usage fields, error forwarding, preserved thinking and MCP tool search.